While scripting encryption setup for a hotel booking assistant, a developer reaches `az role assignment create` and is unsure what belongs in `--assignee-object-id`. He is giving Anthropic access to an Azure Key Vault key for customer-managed encryption keys (CMEK) on Claude Platform.

The value is the `id` of Anthropic's service principal, the entry for the application `anthropic-cmek-client-us` in his Entra tenant. He gets it from the `id` field in the output of the command that creates the service principal:

```bash
az ad sp create --id 8635ae1a-3e5d-44e8-a4ed-e0f614466f87
```

If that command exits with an "already exists" error, this one returns the `id` instead:

```bash
az ad sp show --id 8635ae1a-3e5d-44e8-a4ed-e0f614466f87 --query id -o tsv
```

The identifier typed into both commands is Anthropic's client ID, which serves as the input. The `id` that comes back is what he passes as `--assignee-object-id` when assigning "Key Vault Crypto Service Encryption User" on the key.